January 22, 2027 is the end-of-life date for Opus 4.5 in the Claude Messages API (`POST /v1/messages`). Requests that still name it in the `model` body parameter should migrate to `claude-opus-5-5`, which is described as powerful intelligence for coding, knowledge work and long-running agents. The deprecated value to replace is `claude-opus-4-5`.

Deprecated:

```json
{"model": "claude-opus-4-5"}
```

Recommended:

```json
{"model": "claude-opus-5-5"}
```